Every listing on Devon's used-bicycle marketplace goes through the same routine: describe the photo, draft the ad from that description, then check the ad against the photo. He tried cramming all three into one giant prompt for the Claude API and wants a cleaner structure.

What Devon needs is a workflow. In an app built with the Claude API, a workflow is a series of calls to Claude meant to solve a specific problem through a predetermined series of steps. His problem is specific and the order is known in advance, so he writes the sequence in code: one call for the description, a second for the ad, a third for the check. Devon decides the steps ahead of time. An agent works differently, since there Claude gets a goal and tools and figures out how to complete the goal.